The `vault_ids` field supplies MCP server credentials when a Claude Managed Agents (beta) session is created. It goes in the `POST /v1/sessions` body as a list of vault IDs such as `vlt_abc123`. A vault is a store of credentials, and the one attached here contains credentials for the URL of the MCP server that the agent declared.

```bash
curl -X POST https://api.anthropic.com/v1/sessions \
  -H "Content-Type: application/json" \
  -H "x-api-key: $ANTHROPIC_API_KEY" \
  -H "anthropic-version: 2026-10-21" \
  -H "anthropic-beta: managed-agents-2026-04-01" \
  -d '{
    "agent": "agent_abc123",
    "environment_id": "env_abc123",
    "async_tools": { "type": "enabled" },
    "vault_ids": ["vlt_abc123"]
  }'
```